# Troubleshooting: A Rebuilt Leaf Hash Does Not Match the Inclusion Proof

**Applies to:** custom verifiers for the Access Transparency transparency log (beta), read through the Claude Compliance API.

**Symptom:** You rebuilt the leaf, the log's record of one Activity Feed event, and its hash does not match the event's inclusion proof. Check these parts of your own code.

**Timestamps were parsed and reformatted.** Leaf strings, including `created_at`, `accessed_at`, and `reason_code`, are the exact bytes the feed served. If you derive a timestamp from another representation, reproduce the served form. Both use RFC 3339 UTC with a `Z` suffix, but their fractions differ:

| Field | Fractional digits |
| --- | --- |
| `created_at` | None when microseconds are zero, otherwise exactly six |
| `accessed_at` | Zero, three, six, or nine, whichever is shortest while preserving the nanoseconds exactly |

**The JSON is not canonical.** Object keys must be sorted, insignificant whitespace must be absent, and string escaping must be minimal. A number anywhere in your output signals a mistake, because leaves contain none. The integer `transparency_log_leaf_index` is not a leaf field.

**A prefix byte is missing or confused.** The entry is the version byte plus the UTF-8 canonical JSON. RFC 6962 hashing adds its own prefix: a leaf hashes as `SHA-256(0x00 || entry)`, and an interior node as `SHA-256(0x01 || left || right)`. The `0x00` does not replace the version byte.

**Only one version was tried.** An event without the optional `user_profile_id` must be rebuilt under both `0x01` and `0x02`, and a match on either verifies it. An event with that field as a string is rebuilt under `0x02` alone.

**The event itself changed.** If an optional field was added, removed, or altered in the served event, verification fails on any verifier that rebuilds a leaf version containing that field, no matter which leaf the log holds.